Halfway through a session, a knitting-pattern designer built on the Claude API needs Claude to work harder on the math for resizing a sweater. The developer's first version raised `budget_tokens` at that point, and the stored copy of the long conversation stopped being reused.

Thinking settings are part of the prompt on Claude Platform, so a new `thinking.type` or `budget_tokens` value makes the messages miss the prompt cache, which is that stored, reusable part of the prompt. Two other ways of steering avoid the miss. The app can append a per-message effort setting, or it can write guidance into the latest user message, such as "Recount the stitches for every size before answering." With either one, the cached tools, system prompt and messages are all kept, and the resizing step still gets its steer.